**Claude Approvals: turning it off for one repository without an admin**

Claude Approvals, the GitHub check that reports who still has to approve a pull request, can be turned off for one repository without an Owner or a Claude Ship admin. Delete every policy file from the default branch. If you have an organization policy, also add this entry to the `paths` of each of its rules, in its config repository:

```yaml
- "!org:<repository>/**"
```

Remove **Claude Approvals** from GitHub's required checks before doing this.